A recipe publisher's app has a single AI agent that scales ingredient quantities, looks up seasonal produce on the web and polishes the prose. Its instructions have grown into a tangle, and the developer would like the web lookup and the editing handled by helpers with different instructions, tools and even models.

A multiagent session in Claude Managed Agents (beta) supports that split. A coordinator agent delegates to other agents, and each one runs in its own thread. A thread is a context-isolated event stream with its own conversation history, model, system prompt, tools, MCP servers and skills. All of those come from that agent's own config, so the produce researcher can be configured with web tools while the editor is configured with a style-focused prompt and a different model.

The agents still share one container and filesystem; the thread boundary separates their contexts.